**Surely the broadest scope is the least work? I plan to choose Organization for my Claude key and never think about workspaces again.**

You would think about them on every call. When you create a Developer API key in the Claude Console, **Scope** sets the workspace the key works in. Choosing **Organization** is the option for a key that needs several workspaces, and it comes with a requirement: each Claude API request made with that key must name a workspace in the `anthropic-workspace-id` header.

So **Organization** fits something like a nightly job that calls Claude for three different workspaces, with the job setting `anthropic-workspace-id` on each request. If your code only ever works in one workspace, you can select that workspace as the key's **Scope**.